# Cross-language reference: EFS status fields in the Claude SDKs

Teams that track Enterprise Frontier Safeguards (EFS) customers from services in several languages see different spellings of the same user profile fields. The behavior described here holds in every language.

| Item | Default form | Variants |
|---|---|---|
| EFS object | `programs.efs` | C#, Go: `Programs.Efs` |
| Overall status | `programs.efs.status` | C#, Go: `Programs.Efs.Status` |
| Profile timestamp | `updated_at` | Java, PHP: `updatedAt`; C#, Go: `UpdatedAt` |
| EFS object in list results | `null` | Python, Rust: `None`; Ruby: `nil`; Java: `Optional.empty()` |

**The empty value comes from listing.** When a Java service lists user profiles and finds `Optional.empty()`, or a Ruby service finds `nil`, that tells it nothing about the customer's EFS standing. The populated object appears on a profile retrieved with `GET /v1/user_profiles/{id}`.

**The object has two levels.** In the API reference it is `user_profile_efs_program` on `user_profiles`. The top-level `status` is `pending`, `active`, or `rejected`. The `features` object shows what the approval covers, and each entry there is `active` or `inactive`.

**The levels can disagree.** A Go service that sees `Programs.Efs.Status` at `active` still has to inspect the features, because one of them can become `inactive` with no change to the overall value. After approval of a customer the platform marked, the four features (`data_retention_exemption`, `cmek`, `storage`, `human_review_exemption`) usually activate within seconds, and sometimes need a few minutes.

**The timestamp is a poor filter.** Under any of its three spellings, the profile's update time may stay put through an EFS status change, so it doesn't identify which customers are due for another look.